**Update Bundle Repositories: accepted values for each list**

For each of a Claude Tag Bundle's two repository lists (`repositories` for write access, `read_only_repositories` for read-only access), the JSON body of Update Bundle Repositories has these effects:

| Value | Effect |
| --- | --- |
| List of entries | Replaces the list; order, letter case, and repeats are ignored |
| Empty list or `null` | Clears the list |
| Field omitted | Leaves that list as it is |

Sessions that are already running receive the update too, though not immediately. The Claude Tag API is a beta that only Claude Enterprise organizations can call.